A low `max_tokens` value, the Claude API cap on a single response, hurts agents because one long turn is enough to end an entire attempt. On Anthropic's internal repository-task benchmark, almost every turn finished far below 16,384 tokens. Given a higher cap, only 1.7% of Claude Fable 5.2's turns passed that length, yet a cap of 16,384 ended 85% of its attempts. What a higher cap buys is room for the rare long turn.